**`roles/claude.user` on Google Cloud. Enough to add an OTel destination for Claude?**

It isn't. On Claude Models on Google Cloud (Anthropic managed), your IAM role decides what you can do with OpenTelemetry destinations, the settings that tell the Claude API which OTLP endpoint receives your spans and how to authenticate with it.

| IAM role | What it allows |
| --- | --- |
| `roles/claude.admin` | Open the Claude Console, and add and change destinations |
| `roles/claude.user` | View destinations with the API |

With `roles/claude.user` you can view existing destinations through the API. To create or edit one, ask for `roles/claude.admin`.